A craft brewery's only developer has copied two container images into the brewery's own image store. They belong to the connector that lets Claude look up fermentation tank readings, which runs with Docker Compose. She is unsure where to tell Compose about the copies.

For the Claude Enterprise MCP tunnel stack on Docker Compose, the answer is the `.env` file. Two variables there select the images:

- `PROXY_IMAGE`
- `TUNNEL_CLIENT_IMAGE`

She sets both to the copies in her private registry. Those copies should come from a release that she verified at the public addresses and then copied by digest with a digest-preserving tool such as `crane copy`. If the stack is already running, the edit to `.env` is followed by applying the change. New images need copying to the registry ahead of every upgrade.